An MCP server works with more than Claude. MCP, the Model Context Protocol, is an open-source standard, and for that reason any AI assistant or code editor can use your MCP server, provided that it supports MCP. A server that you wrote to connect Claude to your team's API can therefore also serve those other tools.